A self-employed illustrator watches her monthly software costs closely. She already pays for Claude's Pro plan, and before joining the waitlist for Anthropic's new proactive agent app she has two questions: will it add a charge, and does it come with an allowance of its own?

Anthropic's changelog entry of October 21, 2026 answers both for Claude Duet. During the research preview, Claude Duet is included in the Pro, Max, and Ultra plans, so her existing subscription covers it. It also shares those plans' usage limits, which means that work done in Claude Duet falls under the same limits as the rest of her Pro plan. Both terms are stated for the research preview period. Access itself is by waitlist, starting with subscribers in the US.